A Claude response can stop at `pause_turn`, `server_timeout` or `max_tokens` and still come without a token for continuing the turn, even with the Resumable Messages beta enabled. To detect that case, look in `stop_details`, which is `StopDetails` in the Go and C# SDKs and `stopDetails` in the PHP and Java SDKs. A stop with no token shows a `resumption` field there, written `Resumption` in Go and C#, whose type is `unavailable`.